**`REVIEW.md` files and `/code-review`**

`REVIEW.md` is a file that Claude Code's `/code-review` command follows during a review. The root `REVIEW.md` is read from your `origin` remote's default branch, as of your last fetch, which requires Claude Code v2.1.333 or later. From v2.1.334, the review also follows the default branch's `REVIEW.md` files in most subdirectories with committed changes. That subdirectory behavior applies when you pass a commit range or omit the target.